**Q: Before I act on a connector request for our organization, I'd love to know who is actually asking for it. Does the Anthropic Python SDK give me a way to pull that up?**

Yes, through the `requesters` sub-resource of the beta `connector_requests` resource. Call `client.beta.organization.connector_requests.requesters.list(directory_connector_id, **params)` and pass the `directory_connector_id` that identifies the connector request.

```python
# client is your Anthropic Python SDK client
requesters = client.beta.organization.connector_requests.requesters.list(
    directory_connector_id
)
```

That call sends GET /v1/organizations/connector_requests/{directory_connector_id}/requesters. It returns a `SyncPageCursor[BetaConnectorRequestRequester]`, a page whose items are the requesters of that one connector request. `list` is the only method under `requesters`, and it is part of the SDK's beta namespace.